If Claude paused to ask for missing meeting notes before producing anything, an advisor working in a single exchange might end up with no file. Anthropic's guidance treats a brief carrying one pending part as the deliverable and a question with nothing behind it as a stall. So when the CRM is not connected, the offer to connect it, or the request for a manual summary of the last meeting, comes after the file exists. That ordering is written into the `estate-and-tax-brief` skill of the Claude for Financial Advisors plugin.